**Q: Our team already uses a generic JSON Schema validator and knows the standard well. Is MCP meant to work with that, or does it need its own special tooling?**

A: Working with generic tooling is a stated goal. Model Context Protocol (MCP) proposal SEP-2106 (created 2026-01-06, Final) says that generic JSON Schema validation libraries should work without MCP-specific customization. It removed artificial restrictions on tool schemas in favor of JSON Schema 2020-12, so developers can reuse the JSON Schema knowledge and tooling they already have. This aligns MCP with industry standards such as OpenAPI 3.1, which also uses JSON Schema 2020-12.

Under SEP-2106, a tool's `outputSchema` can be any valid JSON Schema 2020-12 object. Its `inputSchema` accepts any additional keywords but still needs `type: "object"`.